**Packaging your own instructions, code and templates for Claude**

A developer who wants to give Claude a specialized capability beyond the built-in skills arranges it as a folder. Code in Python or JS, such as `processor.py`, can go in `scripts/`, and templates or data, such as `template.xlsx`, can go in `resources/`; both directories are optional. The Claude Skills Cookbook points readers to its third notebook, `03_skills_custom_development.ipynb`, for more on building these custom skills. The piece that cannot be left out is the file of instructions for Claude, named `SKILL.md`.